**Words, tokens and dollars on Claude Opus 4.8**

Claude models measure both capacity and cost in tokens, the units into which a tokenizer divides text. How much text a token covers depends on the tokenizer. The current Claude tokenizer arrived with Claude Opus 4.7, and on it 1M tokens corresponds to roughly 555k words or 2.5M Unicode characters. Models that predate it fit about 750k words into the same 1M tokens.

Claude Opus 4.8 has a context window of 1M tokens. It reads text and images and writes text only. By the current ratio, a 300,000-word collection of meeting transcripts comes to about 540k tokens, a little more than half of the window.

Output has a separate ceiling that depends on the API. The synchronous Messages API allows Claude Opus 4.8 at most 128K output tokens. The Message Batches API raises that to 300k tokens when the beta header `output-300k-2026-03-24` is sent. The header covers nine models: Claude Opus 5.5, Claude Opus 5, Claude Opus 4.8, Claude Opus 4.7, Claude Opus 4.6, Claude Sonnet 5.5, Claude Sonnet 5, Claude Sonnet 4.6 and Claude Haiku 5.5.

Prices are quoted per million tokens (MTok). The base rates for Claude Opus 4.8 are $5 / MTok for input and $25 / MTok for output, and Batch API requests are discounted 50% on both. Sending the transcript collection once costs about $2.70 in input at the base rate, or about $1.35 in a batch. A full 128K-token reply costs $3.20 at the base output rate, which is more than reading the whole collection.